Whenever a new AI model is announced, a computational genomics lead reads its published scores, tries a few random questions and still cannot tell whether it would help her team.

The Claude Academy course AI Fluency for Scientists (beta) holds that new models come out often and that their public scores say little about your own work. Its part titled "Set benchmarks for the progress that matters to you" gives a repeatable way to measure whether AI is getting better at the tasks you care about, and to decide in advance what you will do when it is.

She would finish with her own benchmark, a set of five tasks. When a new model comes out, she can run it and tell in minutes whether that model is better at her work.